# How to Verify Zoom Scribe Credentials and Probe the API

The `scribe` skill of the partner-built Zoom plugin for Claude has a preflight runbook with a short set of checks to run before debugging a Zoom Scribe transcription integration in depth.

1. **Have the right credentials available.** Scribe authentication uses a Build-platform issuer credential pair. Keep the secret server-side.

2. **Reject placeholder values.** Strings such as these should not be accepted as credentials:

```
${ZOOM_API_KEY}
${ZOOM_API_SECRET}
```

   They can make a naive health check look configured while every real call still fails.

3. **Generate a JWT locally.** The JSON Web Token should use `HS256` and expire in one hour or less. Getting this to work locally is the first of the runbook's quick probes. If a later call returns `401` or another auth failure, suspect the wrong credential pair or a token that has expired.

4. **Transcribe a known small file.** This request should succeed:

```
POST /aiservices/scribe/transcribe
```

5. **Check how browser uploads are forwarded.** When the file arrives from a browser, the backend should pass it to Zoom as `multipart/form-data`. A JSON wrapper around a `data:` URI is the form to avoid.

6. **Submit a batch job.** Batch mode is the Scribe mode for many files, long recordings or archive-style processing. A working submission returns `201` together with a `job_id`.

7. **Verify a webhook signature.** Signature verification should work with the secret that has been configured.